Priya runs a landscaping company and has been reading through the skills in the Claude Small Business plugin. A plugin bundles skills, each a set of instructions for one task, with the connectors they read from. The skill she wants most lists a CRM and a payment processor that her crew has never used, so she assumes it won't work for her.

The tools listed beside each skill are only defaults. When Priya customizes the plugin, she can point a skill at the tools her business really runs on, such as a different payment processor, accounting tool or CRM. The skill then reads from those instead.

The plugin needs a Pro, Max, Ultra, Team or Enterprise plan. To begin customizing, she starts a new conversation and types:

```
Customize the "small-business" plugin for me based on my company.
```